When loose ideas need a visual structure that a whole team can work on alongside Claude, the feature to use is Claude Whiteboards, currently in beta. Spoken, typed, or sketched input becomes groups, flows, and diagrams, which Claude draws from sections, arrows, and shapes. To find a board you made earlier, look in the Artifacts tab: a whiteboard is an artifact, and all the whiteboards you create are kept there.